A dependency added to a tau2-bench clone persists in the lockfile and survives a later sync when it is added with `uv add <package>` and not with bare `pip install`. Execution follows the same route, through `uv run tau2 ...` or `uv run python ...`, and reachability is checked with `uv run python -c "import X"`. The initial install is `uv sync`, which replaces both the venv creation and `pip install -e .`. Together these steps form the `uv` path in Anthropic's `rightmodel/TAU_BENCH_SETUP.md`.